**The deprecated `id` field of `DeletedPlugin`**

`id` is a string field in the `DeletedPlugin` object, the response of the Delete Plugin endpoint (`DELETE /v1/organizations/plugins/{plugin_id}`) in the Plugins API for Claude Enterprise organizations. It holds the deleted Plugin's ID, but it is deprecated. Use `plugin_id` instead. Switching loses no information, because `id` always has the same value as `plugin_id`.